**Controlling a Claude Code tool call before it runs**

Suppose you want a script to look at a tool call Claude is about to make and either approve it, refuse it, or pass the question to the person at the keyboard. You may also want to rewrite the arguments first, or give Claude some added context. In Claude Code, all of this belongs to the `PreToolUse` hook event. Its handler returns JSON whose `hookSpecificOutput` object carries the verdict in `permissionDecision`, which gives richer control than the top-level `decision: "block"` pattern that events such as `PostToolUse` use.